Suppose someone asks Claude for help putting together a dinner and Claude starts filling an Instacart cart, or asks about hiking this weekend and sees nearby trails from AllTrails. In both cases the person had already connected that app to Claude, and the topic of the request matched what the app does. This is Claude suggesting a connected app: it pays attention to the subject of the conversation and offers the matching app right in the thread, with no need for the person to mention it.